Themes and outcomes belong on a product roadmap, and tasks do not. That level of detail is called the right altitude, and it reflects the roadmap's job, which is to communicate rather than to serve as a project plan. This description is among the tips in the roadmap-update skill, part of the product-management plugin in Anthropic's anthropics/knowledge-work-plugins repository.